At a wealth management firm, a product manager has approval to build one AI agent and must decide which department gets it. The research desk, the compliance office and the client service team have all asked.

All three requests match examples in Anthropic's financial services guide to building autonomous AI agents. For the single-agent deployment model, a pattern that focuses on one specific use case, the guide names investment research support, compliance checking and customer inquiry handling as the situations in which to use it. Since the pattern is built around a single use case, the product manager would select one of the three for this deployment. The guide, which covers institutions implementing Claude in Bedrock, describes this model as perfect for a first production agent and advises beginning with it to prove value before scaling.